**Can I roll out a postdoc's skill to our entire organization myself?**

*One of our postdocs built a great skill for Claude Science. I'm an Owner on our Team plan. Can I just switch it on for everybody?*

You can, but the postdoc has to act first. On Claude Team and Enterprise plans, an Owner can add a member's skill or plugin for everyone in the organization only after that member publishes it. The member does this by opening the skill or plugin and selecting **Publish to org**. After it is published (and approved, if your organization requires review), you open **Organization settings > Plugins**, find the published copy, and set its **Default access** so that it reaches all members.